# Briefing: Public Holdings for people who trade options

**What it covers.** Options are one of four asset classes that the Public Holdings connector for Claude handles, alongside equities, bonds and crypto. Across all four, a user with a Public investment portfolio can check holdings, research assets and preflight trades without leaving Claude.

**What the listing says about cost.** According to the Public Holdings listing in the Claude marketplace, there are no commissions. The same listing states that rebates can be earned on every stock and ETF (exchange-traded fund) options contract that a user trades.

**Option tools.** Four tools carry the word "option" in their names:

- `get_option_chain`
- `get_option_expirations`
- `get_option_greek`
- `get_option_greeks`

The last two differ by a single letter and are listed as separate tools, one with the singular "greek" and one with the plural "greeks". The connector also has a tool called `get_strategy_quote`.

**Instrument and market data tools.** Beside the option tools, Public Holdings has a group for instruments and market data. It includes `get_all_instruments` and `get_instrument` for instruments, `get_quotes` for quotes, `get_price_history` for price history and `get_bond_details` for bonds.

**Names to keep apart.** The word "quote" turns up in two tool names. `get_quotes` is plural and belongs with the market data tools, whereas `get_strategy_quote` is singular and refers to a strategy.